**Question: Is there any push signal when a Managed Agents vault credential fails to refresh, and does it say which one?**

Yes on both counts. The Managed Agents webhook event type is `vault_credential.refresh_failed`, and the affected credential's ID arrives in `data.vault_credential_id`. Subscribe your endpoint to that type in the Console (Manage -> Webhooks), since an endpoint gets only the types it subscribes to.

After verifying the delivery with the Python SDK's beta method `client.beta.webhooks.unwrap()`, branch on the type and pass the ID to your alerting:

```python
data = event.data
match data.type:
    case "vault_credential.refresh_failed":
        alert_oncall(data.vault_credential_id)
```

`alert_oncall` is a function you write to reach the on-call engineer. The payload is thin, holding only the event type and resource IDs.